**Q: One background job in our Go codebase calls Claude in bulk and clutters our traces. Do I have to rip out the tracer provider to silence it?**

No, leave the provider in place. The Anthropic Go SDK can create a client with OpenTelemetry turned off, using the client option `option.WithoutOpenTelemetry()`. Give the background job that client and keep a traced client for everything else:

```go
client := anthropic.NewClient(option.WithTracerProvider(provider))
quietClient := anthropic.NewClient(option.WithoutOpenTelemetry())
```

Here `provider` is your OpenTelemetry tracer provider. The option is passed to `anthropic.NewClient` and takes no arguments. Route the bulk calls through `quietClient` and the calls you still want to see as spans through `client`.